**Claude can't reach your service in a Slack direct message**

If Claude says in a Slack DM that it lacks a service you use on claude.ai, begin with the account link: messaging `@Claude` triggers a connection prompt when your Claude account isn't connected. Next, open claude.ai/customize/connectors/yours and confirm the connector is listed and isn't asking to be connected. On Team and Enterprise plans, a member can't connect a custom connector until an Owner adds it to the organization. These checks, followed by a new top-level DM, cover Claude Tag's DM connectors.